**Do removal passes help build the evidence?**

Passes spent on taking kept changes out of a faster Claude API configuration serve a second purpose. Because a result and the baseline (today's setup) run in those passes, each such pass is credited to them, as it is to every other configuration it ran. The fresh re-run at the end is credited too. Together these go toward a count that both results and the baseline are meant to reach over the eval: the three full passes called for in a measured latency search.